**`invalid_request_error`: data retention must be enabled**

```json
{
  "type": "error",
  "error": {
    "type": "invalid_request_error",
    "message": "In order to access this model, your organization or workspace must have data retention enabled."
  }
}
```

This body comes with HTTP status 400 from the Claude API. It reports that the requested model is a Covered Model and that the caller's data retention configuration falls short of what the model requires. Covered Models, such as Claude Opus 5.6 and Claude Fable 5.2, need 30-day retention unless the organization qualifies to use them with zero data retention. Claude Mythos models return a 404 `not_found_error` in this situation.